**Q: I'm new to Claude for Manufacturing. If I point the data-consolidate skill at our shared export folder, how does it work out which file is which?**

That happens in Step 1, Discover. The data-consolidate skill, which joins a plant's scheduled exports and connector data into one working dataset, has Claude read the configured export folder and identify each file by two things: its name pattern and its header signature, meaning the set of column headers it carries. Claude then tells you what it identified each file as. Anything it cannot identify is reported by name and set aside. The skill rules out guessing at such a file, skipping it silently, or parsing it in the hope that it fits.